**Mean time to repair in Claude for Manufacturing**

Mean time to repair (MTTR) is the measure attached to diagnosing machine failures in the Claude for Manufacturing plugin, published in the GitHub repository anthropics/claude-plugins-official. The skill that lists it as its metric is `breakdown-diagnosis`, which gathers sensor data, maintenance history, close-out notes, photos and the manufacturer's troubleshooting tree to rank the likely causes of a breakdown.